**Very low versus low but not negligible**

Cheap mistakes are part of what makes a task suitable for an agent, though "cheap" comes in degrees. One agent in the Claude Academy course "Claude with Amazon Bedrock" is rated low but not negligible on the cost of an error, and that agent is Claude Code. The rating of very low belongs to Computer Use.